A systems analyst at a community college is planning an automation that sets up Zoom accounts for adjunct instructors and schedules a meeting for each. Before writing code, he wants a list of what access to request from the people who run the college's Zoom account.

The Zoom plugin for Claude, in the `anthropics/knowledge-work-plugins` repository, lists the prerequisites in its "User and Meeting Creation Chain" guide. He needs a Zoom app that uses Server-to-Server OAuth, which the guide recommends, or OAuth. The app needs two scopes, meaning the permissions granted to it: `user:write:admin` and `meeting:write:admin`. He also needs admin privileges on the Zoom account.

The flow has two write operations, creating a user with `POST /users` and creating a meeting with `POST /users/{userId}/meetings`, so his request should cover both scopes along with the admin privileges.